A catch-all rescue in a Ruby greenhouse-monitoring service logs "summary failed" for everything, so nobody can tell a bug in the app from a problem reaching Claude.

The Anthropic Ruby SDK offers a narrower target. It raises a subclass of `Anthropic::Errors::APIError` both when the Claude API returns a 4xx or 5xx response and when it can't connect to the API. For connection trouble, rescue `Anthropic::Errors::APIConnectionError`, which also catches its subclass `APITimeoutError`, and read `cause`. That attribute holds the underlying exception and shows why the connection failed or timed out.

```ruby
anthropic = Anthropic::Client.new
begin
  anthropic.messages.create(
    max_tokens: 1024,
    messages: [{role: "user", content: "Summarize today's humidity log."}],
    model: Anthropic::Model::CLAUDE_OPUS_5_6
  )
rescue Anthropic::Errors::APIConnectionError => e
  warn "Connection problem: #{e.cause.inspect}"
rescue Anthropic::Errors::APIError => e
  warn "API error: #{e.class}"
end
```

The more specific rescue comes first.